**One formatter for every Claude citation type?**

*I want a single method that renders the quote plus where it came from. What do the C# citation classes share, and where do they diverge?*

`CitedText` is the common part. In the Claude API's C# SDK, `CitationCharLocation`, `CitationPageLocation`, `CitationContentBlockLocation` and `CitationsSearchResultLocation` each expose it. The location needs a branch per type, because the fields have different names:

| Type | Cited input | Location fields |
|---|---|---|
| `CitationCharLocation` | plain text document | `StartCharIndex`, `EndCharIndex` |
| `CitationPageLocation` | PDF | `StartPageNumber`, `EndPageNumber` |
| `CitationContentBlockLocation` | custom content document | `StartBlockIndex`, `EndBlockIndex` |
| `CitationsSearchResultLocation` | `search_result` block | `Source` |

Each entry in `TextBlock.Citations` is a `TextCitation` union, so switch on `citation.Value` inside your formatter and print `CitedText` with the fields of the matched type.